**How to move a Python integration off the Skills API beta header**

Agent Skills are folders of instructions, scripts, and resources that extend Claude. The Skills API, which manages them, is out of beta, so the `skills-2025-10-02` header is optional. Requests that still send it keep receiving the beta response shapes. To move to the current shapes with the Python SDK, work through four steps.

1. Stop sending `anthropic-beta: skills-2025-10-02`, and call `client.skills` where you called `client.beta.skills`.
2. Update the field names. The label `display_title` becomes `display_name`, and the newest-version pointer `latest_version` becomes `latest_version_id`. Because `source` is now an object such as `{"type": "custom"}`, read `source.type` and drop any comparison of `source` with a string.
3. Replace stored versions. The beta identified a version by an epoch-microsecond string such as `"1759178010641129"`. Save the version's `id` in its place, or use `latest`.
4. Audit every delete. Without the header, `DELETE /v1/skills/{skill_id}` removes the Skill together with all of its versions. The beta refused that call while a version existed, so code that counted on the refusal needs a check of its own.

A migrated Skill reference in the `container` value of a Messages request looks like this:

```python
container = {
    "skills": [
        {
            "type": "custom",
            "skill_id": "skill_01AbCdEfGhIjKlMnOpQrStUv",
            "version": "skver_01AbCdEfGhIjKlMnOpQrStUv",
        }
    ]
}
```

The `version` field takes a version ID, as shown, or `latest`. For Anthropic Skills, the pre-built ones, it also takes the catalog version.